**User namespaces and AppArmor as removable blockers of `bubblewrap`**

User namespaces and AppArmor account for two causes that can stop `bubblewrap` from starting on Linux, where the Claude Desktop Code session sandbox needs it. In the first, user namespaces aren't allowed, for example because `user.max_user_namespaces` is `0`, and an administrator can allow them. The second, AppArmor, concerns Ubuntu 24.04 and later. Both can be removed, after which the check is run again:

```bash
bwrap --unshare-user --unshare-net --dev-bind / / /bin/true
echo $?
```